**Renewing the dispatcher's certificate reuses part of the install**

Only a small piece of the original installation has to be repeated when the dispatcher's certificate in self-hosted Claude Managed Agents approaches the end of its 825 days. Three commands are rerun: one `openssl` command and the two `kubectl` commands that come directly after it. A restart with `kubectl -n cma rollout restart deployment/cma-dispatcher` then completes the job. All three repeated commands belong to the Kubernetes install step titled "Create the sandboxes' namespace and certificate."